An on-call engineer at a ski-resort conditions app is about to rerun Terraform for the bucket that holds Claude safety review files. A colleague configured those files to last 6,000 days, and the engineer plans a plain apply with no values passed.

That apply would change the retention. In the Amazon S3 setup for customer-owned storage in Enterprise Frontier Safeguards (beta), `review_expiry_days` (`ReviewExpiryDays` in CloudFormation) sets when Safety Case files and team responses expire. A Terraform apply without it goes back to the default of 2,555 days.

The drop from 6,000 to 2,555 wouldn't be limited to future files. A new number also applies to what is already in the bucket, so a lower one can expire older files and remove earlier versions. The engineer should pass `review_expiry_days` with 6,000 on this apply and every later one.